Couples sometimes ask a wedding-venue marketplace about one date and sometimes about a whole season. The developer wonders whether the availability lookup can serve both a quick single check and a bulk scripted sweep on `claude-sonnet-5-6`.

It can. In the Claude API's programmatic tool calling, where Claude's code calls your tools inside a code execution container, the `allowed_callers` field accepts both callers together:

```json
"allowed_callers": ["direct", "code_execution_20260120"]
```

With this value Claude may call the tool itself or from a script. The recommended setup is still a single caller per tool, either `["direct"]` or `["code_execution_20260120"]`, because one choice gives Claude clearer guidance about how best to use the tool. If season-wide searches dominate, the code execution value fits, since a loop can filter dates before they reach Claude's context. Calls from code require the code execution tool at version `code_execution_20260120` or later.